The label "not in AUM above" replaces "not in AUM/drift above" when a portfolio platform that is also an alternative investment platform has already counted those alts in its drift. This arises once the advisor picks the custodian as book of record. The shared figures then come through a second custodian read, the alts through a separate held-away read, and the platform's main read supplies only performance vs. benchmark, allocation vs. target and drift, and income and fees. Balances, holdings, the household total and alts fields are excluded from it, even for reconciling. The arrangement belongs to `/pre-meeting` in Anthropic's Claude for Financial Advisors plugin.